**The `resolved_by` field on a requester entry**

`resolved_by` shows who decided a member's request for a directory connector in the Claude API's List Connector Request Requesters response. When an organization member made the decision, the value has the same `user_actor` shape as the entry's `actor` field, which names the requester:

```json
"resolved_by": {
  "email_address": "email_address",
  "name": "name",
  "type": "user_actor",
  "user_id": "user_id"
}
```

The field can instead hold the Admin API key that acted, identified by its ID, or be null. This beta endpoint requires `anthropic-beta: ce-connectors-2026-09-16` and serves Claude Enterprise organizations only, apart from those with HIPAA readiness enabled.